**Our team does a lot of work that takes heavy reasoning. A colleague said Opus is the Claude class built for that. Is she right, and how does it do on benchmarks?**

She is right about its purpose. Anthropic calls Opus its powerful model class for reasoning-intensive enterprise tasks. In its July 24, 2026 article on choosing a Claude model, Anthropic said that Opus models consistently rank among the leading models on key industry benchmarks. It named two: GDPval-AA, for knowledge work, and Terminal-Bench 2.1, for agentic coding.

Opus is not the top of the range, though. Anthropic names Mythos, which includes Claude Fable, as its most capable class.